Developers who use Claude Platform on AWS, or Claude Models on Google Cloud (Anthropic managed), were covered when Anthropic made request tracing generally available across the Claude Platform. Both offerings were named explicitly in Anthropic's changelog entry, with the Google Cloud one identified as the Anthropic-managed offering. The feature that became generally available in that announcement is OpenTelemetry tracing, which Anthropic also calls OpenTelemetry for the Claude Platform.